**I believed message threads were strictly opt-in, yet my Claude SDK tool runner seems to be using one. Can I switch that off?**

The SDK's beta tool runner uses a message thread by default. Message threads are the beta Claude API feature that keeps the conversation on the server so later requests send only new messages. Disable the default when you create the runner, where `...` stands for your other arguments.

Python:

```python
tool_runner(..., thread=False)
```

TypeScript:

```typescript
toolRunner({ ..., thread: false })
```

If you leave it on, a runner that creates its own thread defaults to the `continue_unthreaded` setting. It therefore proceeds without the `thread` parameter after a `thread_unsupported_request` error, or when the first continue request after a replay (a full resend of the conversation) returns `thread_not_found` again.